**Q: Syntax for the finance plugin's financial statements command?**

In the finance plugin from Anthropic's knowledge-work-plugins repository, the financial-statements skill is invoked with two arguments:

```
/financial-statements <period-type> <period>
```

The first argument, `period-type`, is the kind of reporting period, such as `monthly` or `quarterly`. The second, `period`, is the period to report. The skill's examples for `period` are `2024-12`, `2024-Q4` and `2024`, which show how to write a month, a quarter and a year. A request for the fourth quarter of 2024 would therefore look like this:

```
/financial-statements quarterly 2024-Q4
```

Qualified financial professionals should review any resulting statement before it is used in reporting or filings.